Lena, a front-end designer on WSL, has copied a screenshot of a misaligned button and wants Claude Code to look at it. She has been describing layouts in words, and when she tried `Ctrl+V`, her terminal swallowed the keystroke.

Claude Code pastes images from the clipboard with `Ctrl+V`, with `Cmd+V` in iTerm2, or with `Alt+V` on Windows and WSL. On WSL both `Ctrl+V` and `Alt+V` are bound, and `Alt+V` is the one to use when the terminal intercepts `Ctrl+V`, as hers does.

The paste places an `[Image #N]` chip at the cursor, which lets her refer to the image by position in her prompt. She can type "make the page in", paste the screenshot, and continue the sentence after the chip.